# Troubleshooting the Claude Code sandbox after version 2.1.349

Claude Code 2.1.349, released on December 16, 2026, changed several rules for sandboxed sessions, in which shell commands run with limited access to files and the network. Run `claude --version` to confirm your version, then look for your symptom below.

**A command that contacts a website failed immediately.** The release reworked the network prompt. A command aimed at a site you had not allowed began failing at once, and a card asked about the site after the turn. On that card, `Ctrl+X O` allowed the site for the current session and `Ctrl+X Y` allowed it always. Claude then retried.

**An alias or shell function from my project is missing.** On macOS and Linux, sandboxed sessions started running shell startup files in an empty folder, so aliases and functions meant for one project stopped loading. In Claude Desktop, variables stopped loading as well. Define them under `env` in settings instead.

**Claude asked permission for a Bash command that sets a variable.** This applies when your shell reads a startup file, such as `.zshenv`, for every command. In that setup, 2.1.349 made sandboxed sessions ask before such a command ran outside the sandbox. Under `claude -p`, the command was refused instead.

**A path in `allowRead` or `allowWrite` no longer grants access.** Check whether the entry ends in a space. On macOS, Linux and WSL, the release made such an entry open only that exact name, space included. An entry written as `"/data/cache "` therefore does not open `/data/cache`. Delete the stray space.